**Does Channel only cripple Claude permanently, even after the guests leave?**

No. In Claude Tag for Slack, the limits of **Channel only**, one value of the **How should Claude work in channels with guests** setting, depend on a guest being in the channel. Claude works out which access applies at the moment a conversation starts.

If the Slack channel contains no guest at that point, the new conversation receives the same access it would have under **Full access**, the value that gives Claude everything the scope provides, including workspace bundles, connectors, instructions, repositories, memory, and skills. So once the last contractor leaves, start a new conversation to get that access. **Channel only** takes effect where the **New** Claude Tag version answers, not on scopes set to **Legacy (disabled)**.